**Q: Can I keep the Claude Code sandbox's network restrictions but stop it from limiting file access?**

Yes. Set `sandbox.filesystem.disabled` to `true`. This Boolean Claude Code setting turns off filesystem isolation and leaves network isolation in place, so commands running in the sandbox can read and write the host filesystem without restriction. Its default is `false`, which means filesystem isolation is active unless you opt out. The key goes in user or managed settings.

One exception: while `CLAUDE_CODE_SUBPROCESS_ENV_SCRUB` is set to `1`, some filesystem limits continue to apply even with the key on. Because sandboxed commands can then write wherever you can, reserve it for workloads you trust.

```json
{
  "sandbox": {
    "enabled": true,
    "filesystem": {
      "disabled": true
    }
  }
}
```